**Same MCP server name configured in three places. Which does Claude Code use?**

Only one of them applies. MCP servers connect Claude to external services and tools, and when several share a name, Claude Code ranks them in this order:

1. The server you added for yourself in this project.
2. The project's shared server.
3. The server you added for all your projects.

This order holds when your organization hasn't deployed a server of that name through managed settings. If it has, Claude Code uses the organization's server over any that you saved for yourself or in the project. Note that a server you added for all your projects ranks below the one your team shares in the project.